# Default timing versus early start, side by side

The tool runner in Anthropic's Python and TypeScript SDKs can drive the agentic loop for the browser and computer toolsets, both in beta. It offers two timings for a turn's calls. By default it waits for Claude's response to end. With early start, a browser or computer call may begin while the response is still streaming.

| Question | Default | Early start |
| --- | --- | --- |
| When can a call begin? | After the response ends | During the stream |
| Which options does Python need? | None | `stream=True` and `run_tools_eagerly=True` |
| Which options does TypeScript need? | None | `stream: true` and `runToolsEagerly: true` |
| Do the URL policy, file policy and `confirm` run before the call? | Yes | Yes |
| Can `confirm` fire mid-stream? | No | Yes |
| How many calls does a toolset run at once? | One | One |
| In what order? | As Claude wrote them | As Claude wrote them |
| What follows a failed call? | That toolset's later calls in the turn are stopped | The same |

Most rows match, because early start moves the starting moment and leaves the execution rules in place. It doesn't make calls parallel, and it doesn't skip the checks you configured, including the `confirm` approval callback.

Two differences need attention in your code. First, once `stream` is set, each pass of your loop over the runner yields a stream where you'd otherwise get a message. Second, a call that has begun can't be recalled. Imagine a click on a "Submit" button that starts early, after which the response hits `max_tokens` or your loop exits. The form is submitted, and Claude never reads the result of that click.